**Q: Claude Desktop warns that commands may stop connecting to older servers, but all of ours are current. Did we misconfigure something?**

Seeing it doesn't mean your servers are old, because the warning shows even when they are new. Claude Desktop v19.39161.1 (December 17, 2026) added it for third-party deployments, to appear from December 21, 2026 wherever `coworkEgressAllowedHosts` lists hosts and the Admin Console isn't used. Its message is that commands in chats and tasks may stop connecting to older servers.

To hide it, set `disableConfigDeprecationWarnings` to `true`:

```json
{
  "disableConfigDeprecationWarnings": true
}
```

That setting hides the warning only until the warning's last day.